# Worked Example: A Bot Rejected with Zoom Error 4012

Suppose a developer has built a bot on the Client View of the Zoom Meeting SDK for Web, the view that uses the `ZoomMtg` object. The bot joins meetings in the developer's own account with no token. When it tries a meeting in a different account, the response has `meetingStatus` 3, `errorCode` 4012 and the message "Anonymous joins are not allowed for this SDK app. Authenticate the Zoom user and provide a ZAK or OBF token."

**Diagnosis.** The Zoom plugin's error reference, in Anthropic's knowledge-work-plugins repository, explains both results. Same-account meetings need no token. Error 4012 is caused by joining a meeting outside your account without authorization, or by providing no OBF or ZAK token.

**Fix.** The reference says bots should use an App Privilege Token (OBF). The developer generates one via the Zoom API and passes it in the `obfToken` join parameter. Had the participant been a user, the app would get that user's ZAK token via `/users/me/zak` and pass it in `zak`.

**Monitoring.** The developer also adds a listener for connection changes:

```javascript
ZoomMtg.inMeetingServiceListener('onMeetingStatus', (data) => {
  // status: 1=connecting, 2=connected, 3=disconnected, 4=reconnecting
  if (data.status === 3) {
    console.error('Disconnected:', data.errorCode);
  }
});
```

Here `data.status` takes one of four values: 1 while connecting, 2 once connected, 3 when disconnected and 4 while reconnecting. On a disconnect, the handler logs `data.errorCode`.